Before the MCP server's own scopes are attached as optional entries, the Keycloak client of a self-hosted Claude Managed Agents deployment is cut down to `basic` alone. Paging forward matters, since `web-origins` and `roles` show up on page two and must go as well. **Full scope allowed** is also switched off in the dedicated scope. All of this happens on the client's **Client scopes** tab.